A benchmarking hobbyist wants to compare as many Claude models as possible on one chore: sorting recordings inside a desktop audio workstation by looking at the screen and clicking. Her question is where to host the experiment so that no model family is missing.

The feature is the computer use tool, and four platforms share its broadest model list: the Claude API, Claude Models on Google Cloud (Anthropic managed), Claude Models on Google Cloud (Google managed) and Microsoft Foundry (hosted on Anthropic). On each, the Messages API has it available, not in beta, for 14 models:

- Claude Fable 5.2, 5.1 and 5
- Claude Mythos 5.2, 5.1 and 5
- Claude Opus 5.6, 5.5, 5 and 4.8
- Claude Sonnet 5.6, 5.5 and 5
- Claude Haiku 5.5

Any of the four covers her full comparison, whereas Claude Platform on AWS lists no Claude Mythos model.